Graduate student Noah wants to follow a Model Context Protocol (MCP) group but fears that showing up commits him to duties he has no time for. His mentor, by contrast, wants a real say in outcomes.

SEP-2149, the Final process proposal on MCP group governance created 2025-01-15, defines tiered participation so different levels of engagement fit different people:

- **Observers** learn without commitment.
- **Participants** contribute without the full responsibilities of a Working Group (WG) Member.
- **WG Members** take on accountability and get decision rights, primarily in Working Groups.
- **Leads/Facilitators** provide operational continuity.

Noah can attend as an Observer, since all group meetings must be open to all community participants, and contribute later as a Participant. His mentor would aim for WG Member status. Membership criteria come from Section 1.3 of SEP-2149, which is kept as a historical record of the accepted design.